**Where Zoom webhook events, meeting commands and bad messages go**

When a Zoom integration creates meetings at high volume, the recommendation in the Zoom plugin for Claude is to put every meeting command and every webhook event through a queue. A message that keeps failing, called a poison message, is set aside in a dead letter queue (DLQ). These two practices together make up the consideration that the plugin's file `distributed-meeting-fallback-architecture.md`, in the anthropics/knowledge-work-plugins repository, names "Backpressure and queueing".